Changing where a Claude Enterprise invitation was sent, or which role it offers, takes two Admin API calls. First take back the existing invite with `DELETE /v1/organizations/invites/{invite_id}`. Then issue a replacement with `POST /v1/organizations/invites`, using the new address or role. Check the invite's status before starting, because the first call is possible in one state alone, the one called `pending`.